Reply.io MCP for Claude, the marketplace plugin that connects a Reply.io account to Claude, covers both control and reporting for outreach sequences. Users can start, pause and archive a sequence, and they can figure out why one isn't sending. For reporting, the plugin lets them pull sequence stats and compare performance across sequences.